**Looking for an `is_linked` method in the SDK**

*I can't find a helper for asking whether a Claude Platform OAuth customer is still linked. What do I call?*

Make an HTTP request from your back end, because the Anthropic SDK doesn't send the `oauth_app_id` parameter that this check needs. Put the customer's user profile ID (`uprof_…`) in the path and your app's client ID in `oauth_app_id`. Three headers go with it: a bearer token for your operator service account, the API version and the beta header.

```bash
curl "https://api.anthropic.com/v1/user_profiles/uprof_01HV9Z?oauth_app_id=clid_01ABcDeFgHiJkLmNoPqRsTuV" \
  -H "authorization: Bearer $ANTHROPIC_AUTH_TOKEN" \
  -H "anthropic-version: 2026-10-21" \
  -H "anthropic-beta: user-profiles-search-2026-08-30"
```

Set `ANTHROPIC_AUTH_TOKEN` only where cURL runs, since the SDK and CLI would use it in place of federation. Claude Platform OAuth is a Beta Service, so the endpoint and its parameters can change.